**`claudeCode.showMessageTimestamps`**

The `claudeCode.showMessageTimestamps` setting makes the Claude Code VS Code extension show when each message was sent. It defaults to `true`, and its minimum extension version is v2.1.284. How the times are displayed depends on the **New Look** setting (`claudeCode.newLook`), which changes the chat panel's design. With New Look on, most timestamps appear on hover.